Sending the same long system prompt to Claude's Messages API again and again does not, by itself, turn on caching. The developer must opt in. One option is a single field in the request body, which lets the system place the breakpoint on the last cacheable block:

```json
"cache_control": {"type": "ephemeral"}
```

The other option marks specific content blocks for finer control over what gets cached. Either way, the field that activates prompt caching is `cache_control`.